**I thought thinking was just on or off with a token budget. What are these other types in the model info?**

There are four, and the Claude Models API lists which ones a model accepts under `capabilities.thinking.types`. The budgeted form you know is `enabled`: extended thinking with a `budget_tokens` value set by the caller. With `adaptive`, the model itself chooses whether to think and how much. `disabled` turns thinking off. `between_tools` also turns thinking off, but any short progress updates the model writes between tool calls are returned as thinking blocks. Each type has its own `supported` boolean, so check the one you plan to send.